Skills in Claude, which are written procedures Claude follows for a single task, are the usual way to repeat a finance request such as monthly variance commentary. They may be turned off for some users. Anyone in that position has a simple fallback: hold on to the first message that requested the commentary, and send it again whenever the work comes back around.